An operations engineer runs an automated account that posts comments on pull requests, and he would like that account, rather than a person, to call on Claude for help. He checks whether Anthropic's plans for its GitHub integration covered this case.

They did. The Claude Code Action responds to @claude mentions in GitHub PRs and issues, and its beta roadmap, ROADMAP.md in the anthropics/claude-code-action repository, includes the item "Support triggering @claude from bot users". The stated purpose was to allow automation and bot accounts to invoke Claude. That entry appears struck through in the roadmap's "Path to 1.0" list. The only other struck-through entry among the eight items is the ability to see GitHub Action CI results.